**How does the build-dashboard skill organize its colors? Are they hardcoded in every rule?**

The main ones are declared once. The `/build-dashboard` skill in Anthropic's Data Analyst plugin (GitHub repository anthropics/knowledge-work-plugins) declares its color system as CSS custom properties on `:root`. The variables fall into five commented groups: background layers, text, accent colors for data, status colors and spacing. Other rules then read a value with `var(--name)`.

```css
:root {
    --bg-primary: #f8f9fa;
    --text-primary: #212529;
}

body {
    background: var(--bg-primary);
    color: var(--text-primary);
}
```

A few values are still written as literals in individual rules, such as the `#dee2e6` border under the data table's header cells.